**Bake the clone into the image, or keep it on a volume?**

*Where should the pre-warmed repo clone live for our Claude Code self-hosted runners? Some of them also serve Claude Tag channel sessions, if that changes anything.*

It does. Claude Code self-hosted environments (public beta on Team and Enterprise plans) give you two placements. You can build the clone into the runner image at `<base-dir>/<repo-owner>/<repo>`, so every fresh container starts warm without reusing a disk. Or you can point `--base-dir` at a persistent volume, on runners you pre-lock to one user's account with `--lock-to-account`, so the disk only ever serves that account. A pre-locked runner never picks up Claude Tag channel sessions, so the persistent-volume option doesn't apply to runners that serve them. For those, put the clone in the image.